**Access requirement for `claude-mythos-5-2`**

`claude-mythos-5-2` identifies Claude Mythos 5.2, which has the same capabilities as Claude Fable 5.2. It is available only to organizations verified through Anthropic's verification programs, of which the Cyber Verification Program is one example. A team running Claude Mythos 5.1 should confirm that its organization has access to Claude Mythos 5.2 before it switches model IDs.